**`ActionButton` colors**

`ActionButton`, the component that draws one-click actions in the Actions Specification (v2) of the Claude Agent SDK email-agent demo, picks its color from the `style` field of the action instance it receives. The `primary` style is blue, `secondary` is gray and `danger` is red. If the instance has no style, the component uses `primary`. The TypeScript lookup is:

```typescript
const styleClass = {
  primary: "bg-blue-600 hover:bg-blue-700 text-white",
  secondary: "bg-gray-200 hover:bg-gray-300 text-gray-800",
  danger: "bg-red-600 hover:bg-red-700 text-white"
}[action.style || "primary"];
```